**Keeping the key in a region outside the US**

All of a Lisbon bike-rental company's infrastructure runs in a European cloud region. Its developer, who maintains a booking assistant on Claude Platform, would like to create the company's encryption key next to everything else and asks whether that location is allowed.

It is. With customer-managed encryption keys (CMEK), a key in your key management service (KMS) wraps the data keys that encrypt stored data, and that key can be outside the US. The trade-off is latency. On Claude Platform and Claude Enterprise, Anthropic processes all encryption operations in US regions, and each wrap or unwrap is a round trip to the KMS.

She has two workable choices. She can keep the key in Europe and accept some cost in latency, or choose one of the lowest-latency regions that Anthropic names in the setup instructions for her KMS.